**The gateway provider versus the Microsoft Foundry provider**

The gateway provider in Claude Desktop on 3P, used with its own Entra ID sign-in, is the option for having users sign in against your own API's app registration. One use is mapping app roles to gateway policy. The Microsoft Foundry provider is not the choice for this case: with in-app sign-in it sends a gateway each user's Entra ID token issued for the Azure Cognitive Services audience.